A property-management firm prototyped its tenant help desk on the Claude API with Claude Opus 5.6, relying on the model to build on its reasoning across turns. Now it plans to move to Amazon Bedrock and assumes that the same model list carries over.

The list is shorter there. Preserved thinking determines which thinking blocks (earlier-turn reasoning that your code sends back) a model can use. On Amazon Bedrock it is available through the Messages API for only four models: Claude Fable 5.1, Claude Opus 5.5, Claude Sonnet 5.5, and Claude Haiku 5.5. Claude Opus 5.6 is not among them.

The firm can pick one of those four, such as Claude Opus 5.5. It can also look at Amazon Bedrock (bedrock-runtime), a separate offering where the feature is available through the Messages API on nine models, including Claude Opus 5.6.